**Keep PHI out of Claude docs, decks, designs, data artifacts, and animations**

Protected health information (PHI) must not go into Claude Docs, Slides, Design, Data, or Motion (beta), because these fall outside the Business Associate Agreement (BAA). They can still be used for other work: an Owner accepts the terms and then enables them from Organization settings > Artifacts. This is how the features work for organizations with HIPAA-ready configurations.